**Cache reuse versus auto memory consistency in the Agent SDK**

Developers using the `claude_code` preset in the Claude Agent SDK can choose between two benefits. Leaving auto memory text in the system prompt preserves its full weight. Moving it to a user message allows cache reuse across sessions, but instructions there count for marginally less, and Claude's adherence to auto memory guidance may be less consistent. The moved text still arrives: the memory directory's location at minimum, often the entire auto memory section. If cache reuse is the higher priority, turn on `excludeDynamicSections` (TypeScript SDK v0.2.98 or later) or `exclude_dynamic_sections` (Python SDK v0.1.58 or later).